Wanting to look at a failed tool's output, or to transform a result before Claude reads it, leads some developers to hand-write the whole agent loop on the Claude API. That extra code is unnecessary for these two needs. Each iteration gives your code a chance to intervene, including inspecting or mutating the tool result on its way back, when you use the SDK tool runner (beta). Human-in-the-loop approval, custom logging and conditional execution are different, and for those the manual loop is recommended.